**Our deny rules are still rough and the server drops out sometimes. Should we enforce anyway or use Inference hooks shadow mode?**

Use shadow mode while you tune. In Inference hooks for Claude Enterprise, shadow mode sends your AI security server the live traffic you chose to check, and the server returns verdicts exactly as it would when enforcing. A request still proceeds to the model when the server denies it or can't be reached. With **Validate tool calls** on, the server receives tool call frames too, and no tool call is blocked.

One exception involves uploads. With **Check files** (beta) on, a few files are still refused in shadow mode, for example if Anthropic can't read your organization's settings.